**What is `[image content not shown]` doing in my transcript?**

*I get it in some Compliance API sessions, while others that surely had screenshots show no trace of them. Is my parser dropping something?*

Your parser is probably fine; the two session families treat non-text content differently. In a local session (run on a user's machine), every image, PDF, or other binary or structured block is replaced by a placeholder `text` block, such as `[image content not shown]`, with `truncated` set to `true`. A remote session (run in the cloud) leaves non-text blocks out altogether, with no placeholder. Raw file bytes are never returned by either family, so the screenshot itself can't be taken from a transcript.